**Q: We have two Zoom app ideas: a custom meeting layout, and a company-branded frame around each employee's own video. Which Layers API mode fits which?**

Use immersive mode for the layout and camera mode for the frame. The Layers API camera mode example in the partner-built Zoom plugin's zoom-apps-sdk skill gives custom layouts as the use case for immersive mode, and personal overlays and branding as the use case for camera mode.

Those uses match what each mode can reach. Immersive mode controls the entire meeting view and can draw any participant. Camera mode affects only the user's own camera feed and can draw only that user. The example's camera mode samples are a branded frame with a bottom bar carrying a company name, and a name tag showing a name and title.